`baa_confirmation_required` closes off one of the two ways to create a customer-linked Enterprise Frontier Safeguards (EFS) workspace on Claude Platform. An Organization Admin can normally use either the Admin API or the Claude Console. If the Admin API's create request returns this value, the admin creates that workspace in the Claude Console instead, through **Create workspace** on the Workspaces page (platform.claude.com/settings/workspaces).